**`helm uninstall` after a failed first MCP tunnel install**

`helm uninstall mcp-tunnel -n mcp-tunnel` is the repair for a Claude Enterprise MCP tunnel whose first Helm install failed. It keeps the `mcp-tunnel` Secret, which can hold a certificate authority already on the tunnel. Check the history first, and uninstall only if it shows nothing but a failed revision 1. Then install the chart again. Substitute your install name if it isn't `mcp-tunnel`.

```bash
helm history mcp-tunnel -n mcp-tunnel
helm uninstall mcp-tunnel -n mcp-tunnel
```